A customer emails a cabinetmaker to ask what a built-in bookcase would cost and how long it would take. The cabinetmaker has not quoted this job, and nothing earlier in the thread mentions a price or a timeline. She wants a reply ready to review without finding a figure in it that she never gave.

The inbox-manager skill in Anthropic's Small Business plugin sets a rule for this in its reply-drafting reference: "Never write a number the owner has not already given." The rule covers prices, dates, quantities and lead times.

If the email thread does not contain the number, Claude has two options. It can leave the figure for the owner, or it can write direction instead of a figure. In the bookcase reply, the cost and the lead time stay unstated until the cabinetmaker supplies them.